The research-synthesis skill in Anthropic's Design plugin (repository anthropics/knowledge-work-plugins) ends with three tips for synthesizing user research. The first is to include raw quotes, on the grounds that "Direct participant quotes make insights credible and memorable." The second is to separate observations from interpretations. The third is to quantify where possible.